**Exercise with solution: deflating two Claude API savings ceilings**

*Problem.* App-side `usage` logs, combined with a reading of the code, divide a Claude API bill as follows (invented figures): fixed system prompt 10%, inlined product manual 30%, per-request payload 20%, output 40%. Nothing is cached yet. The system prompt and manual are byte-stable and shared by all requests, and the manual could be removed. Let *r* be the cache-read rate as a fraction of base input price. It differs by model, so take it from the Pricing page for the model in use. Size the ceilings (upper bounds on saving) for prompt caching and input hygiene.

*Step 1: size each lever alone.* The caching ceiling comes from blending measured uncached input (`uncached_input_tokens` in usage reports) with the code profile to find the stable prefix, then repricing it. The prefix is 40% of the bill, giving 40(1 − *r*)%. Input hygiene targets reference material, tool schemas and oversized media that can be removed or deferred; here that is the manual, giving 30%.

*Step 2: rank.* The order depends on the value of *r*.

*Step 3: reduce each ceiling by its overlap with those ranked above.* The manual can be cached or deleted, and the full savings of both cannot be collected.

- Caching ranked first: deleting the manual saves only its cached cost, 30*r*%.
- Hygiene ranked first: caching keeps only the system prompt, 10(1 − *r*)%.

Either order totals (40 − 10*r*)%, which stays within the 40% these tokens cost. Adding the raw ceilings would overstate the total by 30(1 − *r*) points. This compute, rank and deflate sequence keeps a shortlist from summing past the bill.